**I've run SCIM integrations for years, but every vendor behaves a little differently. We're a Claude Enterprise organization. Is the sync behavior written up anywhere, beyond setup steps?**

It is. The Claude Help Center article "How SCIM sync works for Enterprise organizations" explains SCIM sync, and its title scopes it to Enterprise organizations, which matches your case. It is a different article from "Set up JIT or SCIM provisioning", the one that describes setting up provisioning. Both are in the collection "Identity management (SSO, JIT, SCIM)", which covers single sign-on (SSO), provisioning, and directory sync for a team. Use the setup article to configure SCIM and the sync article to understand how it operates.